**The tool call is waiting during a grant test**

A session that pauses on its MCP tool call in the first test needs you to confirm the call. Once it runs, look through the session's events for the tool's answer, which arrives in `agent.mcp_tool_result`. That session must have been started with the grant's vault and no other. The follow-up run attaches no vault, and it passes only if `no credential is stored` appears for the server's entry in a `session.error` event. Together these open the checks for workload authorization grants (beta) in self-hosted Claude Managed Agents.